Long quiet stretches are normal in a video studio's rendering assistant, where the agent may go a while between requests for the studio's own functions. The developer wants the SDK to keep serving those requests regardless, to log any that fail, and to shut down on command.

The Claude Managed Agents session tool runner covers all three. It is created from the beta namespace of the Anthropic TypeScript SDK with the session ID and a `tools` array, and `maxIdleMs: 0` means no idle timeout:

```typescript
const runner = client.beta.sessions.events.toolRunner(session.id, { tools: [runTests], maxIdleMs: 0 });

for await (const call of runner) {
  if (call.isError) console.error(`${call.name} failed`);
}
```

Here `runTests` stands for a tool defined with `betaZodTool`. Iterating with `for await` drives the runner, `call.isError` flags a failure and `call.name` says which tool it was. Calling `runner.abort()` stops it. Confirmations and agent messages still need a separate event loop, and the latest SDK is required because an older runner can run a denied call.